**How to start a Keycloak realm for self-hosted Claude Managed Agents grants**

These first steps prepare Keycloak to accept the workload authorization grants that a self-hosted Claude Managed Agents deployment signs. You work as the Keycloak administrator. The realm is set up once, and you then add its scopes and agents, repeating those later steps whenever a new scope or agent appears. Leave every Keycloak default alone unless a setup step tells you to change it.

1. **Gather the prerequisites.** Keycloak must be reachable at an `https` URL that does not redirect. Its clock and the clocks of the deployment's servers must be less than 30 seconds apart. You also need the deployment's issuer URL and key set file, plus the exact URL and scope names of the MCP server.

2. **Register the deployment as an identity provider.** In a realm created for only this deployment and this MCP server with one tenant, add a provider of type **JWT Authorization Grant** and give it the deployment's issuer URL. Switch off **Use JWKS URL**, then paste the key set into **Validating public key**.

3. **Create the deployment's client.** Pick any client ID other than the deployment's issuer URL. Enable **Client authentication**, make **JWT Authorization Grant** the only flow, and allow the provider from step 2.

4. **Set how the client authenticates.** Choose **Signed JWT** on the **Credentials** tab. On the **Keys** tab, import the same key set as a **JSON Web Key Set**.

The key set therefore goes in two places: the provider's **Validating public key** field and the client's **Keys** tab. The client's **Client scopes** and **Advanced** tabs, the `platform` claim policy, and the remaining realm steps still follow before scopes and agents are added.